Every notification that reaches a museum's audio-guide builder goes through one routine: look up the resource it mentions, then copy the details into a local table. The routine fails each time a curator removes something, and the failed lookups pile up in a retry queue.

Webhooks in Claude Managed Agents (beta, on the Claude API and Claude Platform on AWS) normally carry just a `type` and an `id`, to be followed by a `GET` call. Deletion events break that pattern, since there is no object left to fetch. They include `session.deleted`, `vault.deleted`, `vault_credential.deleted`, `agent.deleted`, `deployment.deleted` and `environment.deleted`.

The fix is to check the event type before looking anything up. For any deletion event, the routine skips the `GET`, accepts the event itself as final, and removes or marks the local row.